**Why couldn't MCP server authors simply be careful and design their state around the session properly?**

Because they did not control what a session meant. SEP-2567, the Model Context Protocol proposal created on 2026-03-11, argued that server authors decide what to scope to the session, and doing that correctly requires knowing what a session corresponds to. Its example is a Playwright server that ties a browser instance to the session. The author needs to know whether the browser then lives for one user turn, one agent process, or one long-lived chat. The spec at the time did not specify this, and different host applications answered differently. Care on the server side could not resolve that, since the semantics were set by whichever host connected.